**404 Not Found and 429 Too Many Requests in the Zoom REST API**

`404 Not Found` says a resource doesn't exist. The Zoom plugin's common-errors reference, part of Anthropic's knowledge-work-plugins repository, lists its common causes as an invalid userId or meetingId or wrong use of the `me` keyword, which can take the place of a userId in a path such as `/v2/users/me`. It advises verifying the resource ID and checking the `me` keyword rules. `429 Too Many Requests` says the rate limit was exceeded through too many requests per second or per day, and the advice is to implement exponential backoff and throttle requests.